**Why would starting a VM for Devin be hard? Isn't that just boot time?**

Boot time is only part of it, according to Cognition CEO Scott Wu. In a Q&A with Anthropic, he said Cognition has rebuilt Devin's VM (virtual machine) sandboxing many times. He framed the question as how fast the VM is ready from the moment the agent is kicked off, and called that "a really hard problem, because it's not just the actual spin up." The agent also has to be ready to go with the latest code, the latest dependencies, and the right repos.